Calling Claude from services written in several languages means learning a different entry point in each for type-based structured outputs, where a class, struct or schema object describes the JSON Claude returns:

- PHP: `$client->messages->create()`
- Java: `client.messages().create(params)`
- C#: the generic `client.Messages.Create<T>()`
- TypeScript: `client.messages.parse()`
- Go: `client.Beta.Messages.New`, since struct schemas are in beta in the Go SDK

Do not carry the TypeScript `parse()` name over when translating such a request into one of the other four SDKs.